**What ends an MCP event subscription from the server side**

Revoking a principal's access, removing an event type, or changing an event type incompatibly each lead an MCP server to end the affected subscription. The principal is the authorized identity, the same one used for tools. Whichever delivery mode is in use (poll, push or webhook), the client receives one consistent nested `error` shape, such as:

```json
{"code":-32024,"message":"Forbidden","data":{"reason":"Access revoked"}}
```

The Events extension, SEP-3415, created 2026-10-05, calls this subscription termination.